**Worked example: a plate tectonics lesson at three reading levels**

A teacher working in Claude Cowork with Claude Opus 5.5 attaches three files: a photo of a textbook spread (`tectonics-textbook-p214-215.jpg`), a state standards text file (`state-standards-ess2.txt`) and a CSV roster of student reading levels (`my-class-roster-levels.csv`). Level A is below grade, B is at grade and C is above.

**The request.** The teacher asks for a deck of 8–10 slides, three one-page handouts for Levels A, B and C with the same concepts but different vocabulary and sentence length, and an exit ticket, a 3-question worksheet that checks the standard and is identical for every student.

**The result.** Claude returns five files mapped to ESS2-1 and ESS2-2: `tectonics-slides.pptx` (9 slides), `tectonics-reading-A.docx`, `tectonics-reading-B.docx`, `tectonics-reading-C.docx` and `tectonics-exit-ticket.docx`. Each handout is a separate document. A short note records simplified vocabulary, such as lithosphere becoming "Earth's outer shell" and subduction becoming "one plate slides under another" for Level A.

**What was omitted.** The note also covers content that didn't fit. The "Careers in Geology" box appears in no version because it wasn't part of the named standard. The redrawn diagram on slide 4 lacks the original's small inset map, which didn't reproduce clearly enough to include.

**A fourth version.** The version rules are already in the conversation, so one line adds another handout:

```
Add a Level A-EL version: same as Level A, with a glossary box of the five key terms in both English and Spanish, and one labeled-diagram question instead of question 3.
```

Opus 5.5 keeps to the earlier rules while building the new version.